**"Cannot be deleted as it has chats attached to it"**

Chats block the removal of a classic project, meaning one with `is_coordinated` set to `false`, in the Claude Compliance API. While any remain attached, the delete fails with status 409 and a message that the project "cannot be deleted as it has chats attached to it". Find them with `GET /v1/compliance/apps/chats?user_ids[]={user_id}&project_ids[]={project_id}` and remove them individually through `DELETE /v1/compliance/apps/chats/{claude_chat_id}`. Once they are gone, send `DELETE /v1/compliance/apps/projects/{project_id}` again.